**Running a Claude Code hook on an MCP tool call**

Hooking a call to an MCP server's tool needs no special event, because Claude Code treats such tools as ordinary tools in `PreToolUse` and other tool events. Put the tool's full name in the matcher: the prefix `mcp`, the server and the tool, joined by double underscores. The Filesystem server's read file tool is therefore `mcp__filesystem__read_file`, GitHub's repository search is `mcp__github__search_repositories`, and the general form is `mcp__<server>__<tool>`.

```json
{ "matcher": "mcp__filesystem__read_file" }
```